**How to prepare for the supplier and rate questions in Claude for Manufacturing setup**

The `onboarding` skill of the Claude for Manufacturing plugin asks about standards and suppliers in Step 8 and commercial rates in Step 10. These preparations match what it asks for.

1. **Gather your lists as documents.** Step 8 covers the standards the plant is certified to, standard supplier quality clauses, standard commercial terms and the approved supplier list by commodity. The skill has Claude request each existing list as a document and avoid reconstructing it in conversation.

2. **Know which vendors are approved for what.** With a live NetSuite or Infor M3 connection, Claude reads the vendor list from the ERP, and approvals are all it asks about. The `supplier-quote-request` skill draws its candidate list from the approved suppliers.

3. **Choose where rates should live.** Claude is required to state the destination before asking for a number: the plant's private rates page in your Claude account, and never the setup page or a customer quote. The stricter alternative is to set the `MFG_*` environment variables.

4. **Find the downtime cost per hour.** Claude asks for this directly and is told not to compute it during setup. Without it the morning report puts a price on scrap and nothing else, a limit that the skill describes as permanent and quiet.

5. **Be ready to say who is giving the rates.** A confirmed rate is recorded with that person's name and the date. Claude asks if the name has not come up and may not infer it.

6. **Say so when nobody knows a rate.** It enters the rates file as a labelled placeholder with its assumption and is added to the gaps list of missing items. Supplying the real value later makes it confirmed and removes it from the list.